**Self-test: will the API tell you? Model changes in Claude Managed Agents**

In each case, a developer updates the `model` field of an agent in Claude Managed Agents (beta) to a new Claude model. Predict whether the update is rejected, and if not, where the consequence shows.

**1. The update includes a setting that the new model doesn't support.**
The update is rejected. The API returns a 400 error, and the agent stays as it is.

**2. The agent ran with `speed: "fast"`, and the update doesn't mention `speed`.**
The omission resets the setting to `"standard"`. The agent leaves fast mode, which `"fast"` turns on at premium prices.

**3. The agent has an `inference_geo` pin, lists no other agents, and the update omits the pin.**
The agent loses its pin. `inference_geo` is the setting that pins where inference runs.

**4. The same omission, but the agent lists other agents that have the same pin.**
This time the API returns a 400 error instead of dropping the pin. Include `inference_geo` in the update.

**5. The workspace lacks the data retention that the new model requires.**
The update can succeed. The problem appears later, as a `session.error` event when a session calls the model. Check retention before updating, along with the workspace's access to the model and whether its rate limits for the model are high enough.

**6. After the update, the model refuses a turn.**
This shows in the session's event stream. On a `session.status_idle` event, the turn counts as refused if `stop_details` or `stop_reason` has the type `refusal` (`stopDetails` and `stopReason` in Java and PHP; `StopDetails` and `StopReason` in C# and Go). A refusal that gives no details can look like an ordinary end of turn.